Nadia has already written a folder of agent instructions in an open format, and her team is evaluating FastMCP and PydanticAI. She wonders whether the people bringing such instructions to the Model Context Protocol (MCP) talk to those outside projects or work in isolation.

They do coordinate. The Skills Over MCP Working Group, which defines how agent skills (rich, structured instructions for agent workflows) are discovered, distributed, and consumed through MCP, lists coordination with external projects among its in-scope cross-cutting concerns. Those projects include the Agent Skills spec at agentskills.io, FastMCP, and PydanticAI. With the Agent Skills spec, the coordination covers two named topics: content format and well-known URI discovery. For questions about how skill content is formatted, Nadia can consult https://agentskills.io/, and for the MCP Skills extension she can read the modelcontextprotocol/ext-skills repository on GitHub.